Origin is the name for the fixed string that identifies one organization's Access Transparency transparency log (beta, Compliance API), and your verifier builds it locally. Take the UUID from the Organization page of the Claude Console, `platform.claude.com/settings/organization`, and put `axt.anthropic.com/` in front of it:

```bash
ORG_UUID="<UUID copied from the Claude Console>"
ORIGIN="axt.anthropic.com/$ORG_UUID"
```

The Activity Feed serves the same UUID as `organization_uuid`, yet neither the UUID nor the origin may be read from an API response. The UUID is what makes a signed checkpoint yours.